Priya sells logistics software and spends Sunday evenings with three browser tabs open. Her calendar tells her who she is meeting, her inbox holds what they last said, and her CRM shows where each deal stands. Stitching those together for prep, follow-up, and her weekly report eats into the limited hours she has for customers.

Claude can connect to all three sources: calendar, email, and CRM. With those tools connected, it prepares the call preparation, follow-up, and reporting work for her. It can also name the email thread or CRM record that each point came from, so when a brief says a buyer raised a concern about timing, Priya can see which thread holds that remark. She starts by connecting her tools, tries Claude on one real task, and then puts the routine work on a schedule.